A freelance developer is writing the handler that receives Anthropic's notifications for her client's Slack bot, and she isn't sure what form the request headers should take when she hands them to the SDK. She is following the Slack × Claude Managed Agents bridge in Anthropic's claude-quickstarts repository, which runs on Bun.

The call `client.beta.webhooks.unwrap(body, {headers})` wants its headers as a plain map of type `Record<string, string>`. A fetch `Headers` object is not that type, so passing `req.headers` straight through is the wrong shape. The quickstart's `skill.md` guide says to convert it first with `Object.fromEntries(req.headers)`:

```ts
const headers = Object.fromEntries(req.headers);
client.beta.webhooks.unwrap(body, { headers });
```

The conversion turns the request's headers into an ordinary object of string keys and string values, which is what `unwrap()` accepts.